`webhook-sample` is Zoom's official Node.js sample for receiving Zoom webhooks. Three other repositories complete the Webhooks group listed by the Zoom plugin in Anthropic's knowledge-work-plugins repository: `zoom-webhook-verification-headers` covers custom header auth plus webhook validation, `webhook-to-postgres` stores webhooks in PostgreSQL, and `Go-Webhooks` is a Go/Fiber webhook listener. Each of the four is hosted under github.com/zoom.